When an authorization request for an MCP (Model Context Protocol) server arrives with a client_id such as `https://app.example.com/oauth/client-metadata.json`, the URL format tells the authorization server that metadata is waiting at that address. Fetching it is a SHOULD. Confirming that the client_id inside the document matches is a MUST, and so is confirming that the redirect URIs match the ones the document lists. This is how servers process Client ID Metadata Documents under SEP-991, created 2025-07-07. Changes made to MCP after that proposal reached Final status are not reflected in it.